A `strategy` block under the existing `gateway` key in `values.yaml` lets a Helm install of the Claude Enterprise MCP tunnel stack stop an old pod before starting a new one. Use it if the install must run at the tunnel client limit, then apply the change. With one replica, the cluster has no connection during a rollout, and it stays down if the new pod can't connect.

```yaml
gateway:
  strategy:
    type: RollingUpdate
    rollingUpdate: {maxSurge: 0, maxUnavailable: 1}
```